# Worked example: a Settings > Developer MCP server in a Claude Desktop SSH session

Priya uses Claude Desktop on a Mac and opens an SSH remote session to a Linux host. The Claude Code engine for that session runs on the host, not on her Mac. She added a local MCP server under **Settings > Developer**, with these example values:

| Item | Value |
| - | - |
| Command | a path under `/Applications/` |
| Argument | contains an access token |
| Environment | `MCP_TOKEN`, `DEBUG`, `TRACKER_URL` |

**Where would it run?** On the host. User-added local servers belong to the host group, along with servers in copied plugins from outside the `org-plugins` directory and servers in the host's own Claude Code configuration, such as the SSH user's `~/.claude.json` or a project's `.mcp.json`.

**Does it load?** Not with this command. On a Linux or macOS host, Claude Desktop leaves out a server whose command points into a macOS or Windows folder, and `/Applications/` and `C:\` are both examples. Priya needs a command that isn't such a path.

**What is sent once the command is fixed?** Claude Desktop passes the command and its arguments, so the token in the argument reaches the host. Of the environment variables, `MCP_TOKEN` goes because its name begins with `MCP_`, which delivers that secret too. `DEBUG` goes because it is one of a few fixed logging and runtime names, as is `NODE_ENV`. `TRACKER_URL` fits neither group, so the server on the host doesn't receive it from Claude Desktop.